The developer of a language-flashcard generator has a simple rule for the Claude API: when card quality looks shaky, turn effort up a notch. She wants her cost search to use the same rule and assume each higher notch scores better.

Quality along the effort axis is only weakly monotone, so the rule is unreliable. In one measured Claude model family, high effort scored below low effort on single-run screens. The result was a tie within the measured noise band of about ±6, yet the high notch used 1.7× the tokens.

For this reason the model × effort staircase walk, which searches a grid of model tiers and effort notches for the cheapest cell above a quality floor, never leans on effort raising quality. It depends on two other regularities: cost rises with effort within a tier, and quality rises with tier at fixed effort.